A developer who wants a Claude API task to finish in fewer seconds has several ways to exchange capability for time, including lower effort and a different model. One option gives up more capability than the rest: disabling thinking, on the models that allow it. No thinking tokens get generated, which is why the wait usually drops, yet quality can fall by a large share. That risk makes thinking off the steepest of these trades.